Multiple identities is the Anthropic Terraform provider's mechanism for managing more than one organization, with a provider block for each. It matters to teams that have both a Claude Console organization and a Claude Enterprise organization, since the two are separate. Claude Tag, whose API is in beta, can be managed only for the Claude Enterprise organization, so that organization gets one provider block and the Console organization gets another.